The treasurer of a small nonprofit reviews a volunteer coordinator's ask for a higher Claude spending cap. The budget for the quarter is already committed, so the answer is no. The developer who maintains the nonprofit's admin tools needs the call that turns the ask down.

In the Claude API, a pending spend limit increase request is denied with a `POST` to the request's path plus `/deny`. The request's ID replaces the placeholder:

```
POST /v1/organizations/spend_limit_increase_requests/{spend_limit_increase_request_id}/deny
```

The endpoint acts on a pending request, one whose status is `"pending"` rather than `"approved"` or `"denied"`. It mirrors the approve endpoint, which uses the same method and path but ends in `/approve`, so the developer can build both actions in one function and change only the last path segment.